Other workloads in a music-licensing company's cluster sign in to HashiCorp Vault with their pod's service account token. Copying that pattern for a self-hosted Claude Managed Agents server installed from the server Helm chart got the developer nowhere.

The chart gives the server's pods no service account token, so the `kubernetes` login method doesn't work with it. The `approle` method does: the server logs in with a role ID plus a secret ID read from a file. Put the secret ID in a Secret in the server's namespace, and name that Secret in the chart's `server.extensionFiles.secretName`. The chart mounts each key as a file under `/run/cma-server/extension-files/`, so for a key named `secret-id` the settings are:

```yaml
secret_store:
  type: hashicorp_vault
  address: https://vault.internal:8200
  prefix: cma-server/prod/
  approle:
    role_id: <role-id>
    secret_id_file: /run/cma-server/extension-files/secret-id
```